**Claude writes JSON fine when I ask nicely in the prompt. What does the structured outputs feature add?**

It adds a schema that the response follows. Structured outputs on Claude Platform make Claude's responses conform to a specific schema that you define, so your program can parse them. The value shows up when an answer feeds into other code. Suppose one step extracts a customer's name and email address, and the following step uses both: if the answer arrives without `email`, that following step can break. A single missing field is enough. With structured outputs, you describe the fields you need and send that description with the request, and Claude answers with JSON containing those fields. In rare cases a response can still fail to match the schema.